**No instructions for your deployment tool in a tunnel repair step**

A Kustomize user repairing a Claude Enterprise MCP tunnel may reach a step with nothing written for that tool. The answer, for Argo CD and for `kubectl apply` (which includes Kustomize), is to follow the Helm instructions there. Unless a step states something different, Helm commands are written for `values.yaml` and the name `mcp-tunnel`, while Docker Compose commands belong in the install's deployment directory. If your install was named differently, replace `mcp-tunnel` with that install name throughout, including on linked pages.